**Q: I want to read the code behind claude-code-security-review before trusting it. How is the repo laid out?**

The README of anthropics/claude-code-security-review describes the architecture through the `claudecode/` directory. Start with `github_action_audit.py`, the main audit script for GitHub Actions. The security audit prompt templates are in `prompts.py`. False positive filtering involves two files: `findings_filter.py` contains the filtering logic, and `claude_api_client.py` is the Claude API client used for that filtering. `json_parser.py` provides JSON parsing utilities, and `requirements.txt` lists the Python dependencies. Test suites are the files matching `test_*.py`. The `evals/` subdirectory holds eval tooling for testing Claude Code on arbitrary pull requests.